**Switching a Bedrock service to a `bedrock-runtime`-only Claude model in Rust**

Imagine a Rust service that already talks to Amazon Bedrock through a `bedrock_mantle` client, and a ticket asks to move it to Claude Opus 5.6. Changing the model is not the whole job. Claude Opus 5.6 is offered on `bedrock-runtime` only, and the Claude API Rust SDK, which ships two Bedrock modules, reaches models of that kind through the other one. The service's client therefore has to come from the `bedrock` module in `anthropic::platforms`.